An investigator has concluded that a vendor's material played a part in a failure but was probably not the whole story, and he is only moderately sure. He wants to record both the partial blame and his uncertainty.

The supplier-caused flag contract of Anthropic's claude-for-manufacturing plugin, the payload that `root-cause-capa` sends to `supplier-quote-request`, has two required enum fields for this. The `determination` field takes one of three values: `supplier_caused`, `supplier_contributing` or `not_supplier_caused`. The `confidence` field takes `high`, `medium` or `low`. His case would be written as:

```yaml
determination: supplier_contributing
confidence: medium
```

Because both fields are required, every flag states how much the supplier is responsible and how firmly that finding is held. The same enum also lets a flag record that the supplier was not the cause.